A production alert at the online car retailer Carvana used to wait until an engineer picked it up. Anthropic's case study of the company, a large retail services business in North America, describes a different sequence now. By the time an engineer starts manual work, the team owning the affected code has been identified and a root-cause analysis has been posted in that team's preferred format. The investigation can start the moment the alert lands in Slack, and the product carrying it out is Claude Tag.